**Q: I can't tell what chatbots like Claude are really able to do and where they fall short. Is there something that explains how these models work so my expectations are realistic?**

AI capabilities and limitations, on Claude Academy, addresses that question. Its purpose is to help you build an accurate mental model of what large language models can and cannot do. Five topics are covered: next-token prediction, knowledge, working memory, steerability, and context limits. As the title suggests, it treats both sides, the things these models can do and the limits they have. It's part of "Build your AI fluency" in the "Claude for personal use" collection.